**Q: I assumed the header on an AskUserQuestion prompt could just repeat the whole question. It can be a full sentence, right?**

No. The interactive-commands reference in the plugin-dev plugin's command-development skill (anthropics/claude-plugins-official) sets a maximum of 12 characters for the header so that it displays cleanly. In AskUserQuestion, the tool a Claude Code slash command uses to put choices to the user, the header is a short label and the full wording belongs in the question. One of the reference's examples pairs them like this:

```markdown
Question: "How would you like to set up?"
Header: "Setup type"
```

"Setup type" is 10 characters, and "Dependencies", another header used in the same reference, is exactly 12.